`ICameraController` is a Windows-only helper in the Zoom Meeting SDK that provides device-level control of the local user's camera. It is obtained by calling `GetMyCameraController()` on the `IMeetingVideoController`, and the Zoom plugin's guide wraps that code in `#if defined(WIN32)`. The guide cautions that the interface details depend on the SDK version and advises checking the headers.

```cpp
#if defined(WIN32)
IMeetingVideoController* videoCtrl = meetingService->GetMeetingVideoController();
if (!videoCtrl) return;

ICameraController* cameraCtrl = videoCtrl->GetMyCameraController();
if (!cameraCtrl) return;
#endif
```